**Detecting CI incidents at Anthropic, before and after the on-call Claude**

Sachin Malhotra of Anthropic's Continuous Integration (CI) team named two major failure modes in how incidents used to be detected. His article of August 18, 2026 pairs each with a practice that uses the team's on-call agent, which is built on Claude Tag and works in Slack.

| Earlier failure mode | Practice with Claude |
|---|---|
| Humans struggle to set perfect rules with perfect thresholds, especially without enough data to analyze traffic patterns. | Claude analyzes the data and incoming alerts for the first few days of a new service, suggests additional rules, and fine-tunes any that are overly broad or narrow. |
| Alert fatigue sets in, because checking and vetting every alert is tedious. | Claude monitors every relevant alert in each alert channel and applies the criteria in a root `oncall.md` file. |

The criteria in `oncall.md` settle whether an alert can wait until the morning or whether the on-call engineer needs a page. Malhotra gave an example of what a rule could look like once tuned from the data: "If the error rate is greater than 2% for longer than 5 minutes AND it's not a known deploy window, page the on-call otherwise write it to lessons.md." The `lessons.md` file is the team's running incident log.

People can also start the process. A member of the CI team may report an issue in the on-call channel. Alternatively, anyone in the company may open an incident through an internal page; when it is marked as a CI infrastructure incident, a Slack channel is provisioned for it and the on-call Claude picks it up.

Malhotra's key takeaway is that the alerting process is deterministic, while on-call escalation has both deterministic and agentic paths.